**Authenticating to Agent Platform with a mounted key file**

For a Claude apps gateway hosted somewhere other than GKE, Cloud Run or GCE, one way to reach Google Cloud's Agent Platform is to mount a service account's JSON key file as a secret and tell the gateway where it is. Write the plain path in `gateway.yaml`. Don't wrap it in `${file:…}`, since that expansion resolves to a file's contents and the gateway wants the location. The field, inside the `auth` block of the `vertex` upstream, is `service_account_json`:

```yaml
    auth: { service_account_json: /secrets/sa.json }
```